# Questions an administrator asks about the Claude Code sandbox proxy

**What does the proxy do if `sandbox.network` is never set?**
That object controls the hosts, ports, and sockets available to sandboxed commands, and the proxy that carries their outbound traffic applies its lists. Left unset, it pre-allows no domains, and the permission mode determines how each new host is handled.

**Can developers set `sandbox.network` themselves?**
Yes. User, project, local, and managed settings files all accept it. The sub-keys `strictAllowlist`, `allowManagedDomainsOnly`, and `tlsTerminate` are read from fewer sources.

**Why is a domain allowed or blocked when no domain list names it?**
Look at the permission rules. When `WebFetch(domain:...)` allow and deny rules apply to the sandbox, Claude Code adds their domains to `sandbox.network.allowedDomains` and `sandbox.network.deniedDomains`.

**What happens to AWS requests that the proxy can't re-sign?**
When AWS credentials are masked, commands sign with a placeholder access key ID. For such requests, `sandbox.credentials.sigv4` (user or managed scope) holds a choice for each of `streaming`, `presigned`, and `sigv4a`. The value `"deny"` has the proxy fail the request. The value `"passthrough"` has it forward the request with the placeholder signature, so AWS's own rejection reaches the tool. With the setting unset, which is the default, every form is `"deny"`.

**How do I forward only aws-chunked streaming uploads?**

```json
{
  "sandbox": {
    "credentials": {
      "sigv4": {
        "streaming": "passthrough"
      }
    }
  }
}
```

The proxy stops failing those uploads itself, and the tool sees the rejection that AWS returns.